The lead of a small platform team runs an agent whose main loop uses one model and hands side tasks to subagents on another. She wants to see which model is consuming tokens, helper work included, but summing `usage` only shows the main loop.

The Claude Agent SDK result message carries a per-model breakdown that includes subagents: `modelUsage` in TypeScript and `model_usage` in Python. It maps each model name to token counts and cost. Like `total_cost_usd`, it is a running total, so she reads the latest result rather than adding results together.

```typescript
import { query } from "@anthropic-ai/claude-agent-sdk";

for await (const message of query({ prompt: "Summarize this project" })) {
  if (message.type !== "result") continue;
  for (const [modelName, usage] of Object.entries(message.modelUsage)) {
    console.log(modelName, usage.inputTokens, usage.outputTokens, usage.costUSD);
  }
}
```

`costUSD` is a client-side estimate, not authoritative billing data.